**Can someone break down by family what supports adaptive thinking on Claude Models on Google Cloud (Google managed)? I only need counts and versions.**

The total is 17 models, all through the Messages API:

- **Opus, six:** Claude Opus 5.6, 5.5, 5, 4.8, 4.7, and 4.6
- **Sonnet, four:** Claude Sonnet 5.6, 5.5, 5, and 4.6
- **Fable, three:** Claude Fable 5.2, 5.1, and 5
- **Mythos, three:** Claude Mythos 5.2, 5.1, and 5
- **Haiku, one:** Claude Haiku 5.5

Adaptive thinking lets Claude decide on each request whether to reason and for how long. On a model where it is off by default, set `thinking` to `{"type": "adaptive"}`. Claude Mythos Preview is not among the 17 on this platform.